For the most up-to-date Zoom API documentation, the deprecated OpenAPI spec files are the wrong place to look. The Zoom plugin for Claude, in its OpenAPI reference in anthropics/knowledge-work-plugins, sends developers to two official Zoom pages instead. One is https://developers.zoom.us/changelog/, the API Changelog, and the other is https://developers.zoom.us/docs/api/rest/reference/zoom-api/methods/, the REST API Reference.